**Where's the organization-wide off switch for scheduled tasks in claude.ai? I can't find it near the IP allowlist.**

It lives on a different page. In claude.ai, go to **Organization settings**, open the Capabilities settings page (`https://claude.ai/admin-settings/capabilities`), and find the **Remote sessions** section. A Claude Enterprise owner can turn off the **Scheduled tasks** setting there, which stops new cloud scheduled task runs for every member.

The setting matters because the Claude Enterprise IP allowlist (in beta) doesn't stop a blocked user's cloud scheduled tasks from starting runs. One exception survives the switch: scheduled tasks that belong to Claude in Slack can keep running after it's off.